Two jobs in a car-rental back office broke on the day the team upgraded its model. One always makes Claude call a booking-lookup function; the other drives a fleet website by screen, mouse, and keyboard.

Both failures match what Claude Sonnet 5.5 (`claude-sonnet-5-5`) rejected at its September 28, 2026 launch. The first job uses forced tool use: `tool_choice` of type `any` or `tool`, which requires a tool call. On Claude Sonnet 5.5 both types returned a 400 error, so those settings have to come out of the request.

The second job declares `computer_20251124`, the earlier computer use tool. Claude Sonnet 5.5 did not accept it on the Claude API or on Claude Models on Google Cloud (Google managed). If the rental team runs on either platform, that job cannot use Claude Sonnet 5.5 while it still sends this tool version.